**Picking a model that can request shell commands**

Anyone choosing a Claude model for shell-based work has options in several families. Haiku offers `claude-haiku-5-5` and `claude-haiku-4-5-20251001`. Sonnet offers `claude-sonnet-5-6`, `claude-sonnet-5-5`, `claude-sonnet-5` and `claude-sonnet-4-6`. From Opus there are `claude-opus-5-6`, `claude-opus-5-5`, `claude-opus-5`, `claude-opus-4-8`, `claude-opus-4-7`, `claude-opus-4-6` and `claude-opus-4-5-20251101`. Mythos contributes `claude-mythos-5-2`, `claude-mythos-5-1`, `claude-mythos-5` and `claude-mythos-preview`, and Fable adds `claude-fable-5-2`, `claude-fable-5-1` and `claude-fable-5`. Every one of these models supports the Claude API bash tool, the client tool whose commands the developer's application executes.